**When a fresh draft beats a markup**

Sometimes a vendor's clause sits so far from what the team can accept that word-by-word edits would be harder to follow than new text. Only then is replacing the whole clause justified, and the counterparty should be told directly. The cover note explains that the clause was replaced instead of marked up because the changes were extensive, and it offers to walk them through the delta between the two versions. This exception to small-edit redlining is set out for Claude in the `vendor-agreement-review` skill of Anthropic's claude-for-legal GitHub repository.